Practice-schedule emails for a youth orchestra are drafted by a C# desktop app, and the hosting company's gateway forwards only calls that show a key in `X-Api-Key`. The machines also have Anthropic credentials in their environment variables, left over from other tools.

The Anthropic C# SDK v13 uses API version `2026-10-21` and sends `ApiKey` as `Authorization: Bearer <key>`. To satisfy the gateway, the app sets the header itself through `ExtraHeaders`:

```csharp
AnthropicClient client = new(
    new ClientOptions
    {
        ApiKey = null,
        AuthToken = null,
        ExtraHeaders = new Dictionary<string, string> { ["X-Api-Key"] = apiKey },
    }
);
```

The two `null` values deal with the leftovers. They stop a credential found in `ANTHROPIC_API_KEY` or `ANTHROPIC_AUTH_TOKEN` from going out along with the hand-set header. If the hosting company later updates its gateway to read `Authorization`, this workaround is no longer needed.